The owner of a small bookshop chain wants an all-round assistant for odd jobs in the shop's Go code. Her contractor wonders whether to give it internet access from day one, in case some future task needs it.

For Claude Managed Agents, the starting point is to leave the web off. Anthropic's Go examples create agents with both web tools, `web_fetch` and `web_search`, disabled. Setting `enabled` to true on either one is meant only for a job whose description needs the web. A general-purpose or open-ended assistant like the bookshop's stays off.

```go
Configs: []anthropic.BetaManagedAgentsAgentToolConfigParamsUnion{
    {OfWebFetch: &anthropic.BetaManagedAgentsWebFetchToolConfigParams{Enabled: anthropic.Bool(false)}},
    {OfWebSearch: &anthropic.BetaManagedAgentsWebSearchToolConfigParams{Enabled: anthropic.Bool(false)}},
},
```

The contractor should also tell the owner how to switch a tool on, which in Go means changing its `Enabled` value to `anthropic.Bool(true)`.